Signed agent tokens from a self-hosted Claude Managed Agents server need two pieces of configuration: a URL to name as their issuer, and a key to sign them. The issuer URL uses `https://`, appears in the `iss` claim, and goes in `agent_identity.issuer` or `CMA_AGENT_IDENTITY__ISSUER`. The key's location goes in exactly one of `key_file`, `key_secret`, or `kms_key` under `agent_identity`. Even a lone setting such as `agent_identity.token_lifetime` activates agent identity, so it brings both requirements with it.